Suppose a user shares a Claude chat about a trip itinerary, then sends several more messages in the same conversation. People who open the shared page see only what existed when it was shared, and the newer messages remain private. To bring them into view, the user has to update the snapshot. This is how a public link works on Claude's Free, Pro, Max, and Ultra plans: it captures one moment of the chat.